The `durations` list in the Tool Calls field of the Claude Cookbook "Tool evaluation" report (Python notebook, September 10, 2025, model set to `claude-sonnet-4-6`) times each tool call, while the Duration field times the whole task. In the sample report the two were far apart. Calculator calls took about 0.0001 seconds each, with values such as `9.560585021972656e-05`. The compound interest task, with 6 calls, lasted 18.64s, and the projectile task, with 12 calls, lasted 31.06s.